A position seen in a full-viewport browser screenshot can be handed to a browser action in that same frame of viewport pixels. The horizontal distance from the left edge goes in `x`, the vertical distance from the top edge goes in `y`, and neither number may be below 0. Together with `type: "coordinate"`, those two values make up the object that the Claude beta Messages API names `BetaBrowserCoordinateTarget`. The top-left corner of the viewport, for instance, is written like this:

```json
{ "type": "coordinate", "x": 0, "y": 0 }
```